Gambit Robotics tested its Claude-powered kitchen device for six months across multiple prototypes. According to Anthropic's case study, the most consistent user feedback after that period was that the real-time, recipe-specific guidance is what sets the product apart. The system adapts as people cook, whether they move faster, move slower or take steps out of order.